Court bookings at a tennis club go through a Python agent with two actions, one to look at a day and one to add an entry. A new volunteer finds the file long and has to scroll between the argument descriptions and the code they describe. The committee's one condition for a rewrite is that members see the same answers.

Anthropic's calendar example shows this migration for `create_calendar_event` and `list_calendar_events` on `claude-opus-5-6`. Moved from a hand-written loop to the SDK tool runner, the agent's output is identical: it finds the 2pm to 3pm meeting on March 30 and books the planning session for 10am to 11am. The code drops to roughly half the lines. Each schema lives next to its implementation, because `@beta_tool` derives it from the function signature. The loop becomes one call, `client.beta.messages.tool_runner(...).until_done()`, in the beta namespace.